**Q: This week's `docket-watcher` report shows no new filings on one of my matters. So nothing has happened in the case and I can skip it?**

That conclusion isn't safe. The README for the `docket-watcher` template in Anthropic's anthropics/claude-for-legal repository warns that "A quiet docket is not a clean docket." It gives two reasons: clerks docket late, and minute entries sometimes arrive days after the event they record.

The agent pulls the filings that are new since its last check, so it can report only what has reached the feed. An event may already have taken place in your matter without appearing there yet. As the README puts it, "No new filings" is a statement about the feed, not a statement about the case.